**Q: I'm new to the employment-legal plugin from claude-for-legal. Which commands review an offer, a firing, or a contractor arrangement?**

Each has its own command:

```
/employment-legal:hiring-review
/employment-legal:termination-review
/employment-legal:worker-classification
```

The hiring review covers an offer letter and its restrictive covenants, with a jurisdiction check on non-compete enforceability, pay transparency and required notices. The termination review flags severance, release, final pay timing and high-risk indicators before the decision is made. Worker classification sorts an engagement into employee, IC (independent contractor), temp or vendor, and includes a misclassification gap analysis. Every output of the plugin is a draft for attorney review, not a legal conclusion.